**Q: My logs show `token_refresh_lock_contention`. I built on the Zoom plugin's token broker example. What triggers that error?**

The `TokenBroker` in the Zoom plugin's distributed meeting fallback reference (anthropics/knowledge-work-plugins) throws it after two things go wrong in sequence. First, the broker needed a refresh but could not get the distributed lock `zoom:s2s-token:refresh`. Second, after sleeping 200 ms and re-reading the cache, it found no token with more than 30 seconds left:

```ts
const gotLock = await this.lock.acquire('zoom:s2s-token:refresh', 10_000);
if (!gotLock) {
  await sleep(200);
  const retryCached = await this.cache.get('zoom:s2s-token');
  if (retryCached && retryCached.expiresAtMs - Date.now() > 30_000) {
    return retryCached.accessToken;
  }
  throw new Error('token_refresh_lock_contention');
}
```

The cache is re-read once. A token with over 30 seconds remaining is returned, a looser margin than the 60 seconds required on the first cache check.